**TTFT and the size of what Claude must read**

TTFT, short for time to first token, is the wait between sending a Claude API request and getting the first token of the reply. It grows with each input token that is not read from the prompt cache, and the addition recurs on every call that sends that token. Giving the model less to read therefore cuts latency under one condition: the wait that matters to the application has to be the first-token wait, not the time for the whole task.